**Q: A mentor told me that once we're scaling, outsiders will look at how the company is run and not only at what the product does. Is that how Anthropic's Founder's Playbook sees it?**

Yes, your mentor's view matches the guide. Anthropic's "The Founder's Playbook: Building an AI-Native Startup" says that at the Scale stage, public investors, analysts, regulators, enterprise procurement teams and acquirers apply greater pressure and greater skepticism, because the stakes are higher. Both the product and the organization have to withstand that external scrutiny. The product's capabilities are part of what gets examined, and so are the governance, compliance posture, financial controls and strategic narrative that surround it.